The chart of verb tenses that Claude drew for Noor's Spanish revision had two faults. Its practice questions were too easy, and several labels were cut off at the edge. She was about to abandon the chat and start again from scratch.

Starting over is unnecessary, because the first version of an inline visual, a diagram or tool that Claude builds inside its answer, is a starting point. Noor says what is missing, too simple or off, and Claude redraws it. She might ask it to add a layer for irregular verbs or to make the practice harder. When a visual renders oddly, with overlapping elements or cut-off labels, she asks Claude to fix the formatting.

The visual can keep evolving with the conversation. This applies on claude.ai web and the desktop apps, on all plans during the beta; mobile is not yet supported.